# Review comments on a Claude Tag rollout plan

The plan under review deploys Claude Tag, Claude in Slack, in a self-hosted environment, where sessions run on the organization's own runners. Four lines make assumptions about memory that don't hold.

> Reuse one long-running container for all sessions.

Change this. A shared container retains session transcripts and Claude Tag memory, including memory from private channels and group DMs, and a later session on that container or disk can both read and alter them. Anthropic strongly recommends a fresh container or VM for each session.

> People can clear their DM notes by disconnecting their Claude account in Slack.

That action doesn't delete them. Claude keeps separate notes for each one-to-one direct-message conversation and stores them with the workspace, not with the person's Claude account. Deletion happens when an Owner disconnects the workspace.

> Making #data-eng private will pull back everything it shared.

Workspace notes, which Claude reads in every channel of the workspace, stay in place if they were saved while the channel was public. To stop sharing them, an Owner deletes them from the workspace's memory files in Claude Tag admin settings at claude.ai/admin-settings/claude-tag. The notes specific to #data-eng stay with the channel through the switch, and Claude continues to read and extend them there.

> Memory needs no upkeep after launch.

Entries go stale. After some weeks, a note may refer to a repository, owner, or convention that is gone. Add a step that asks Claude in each channel to review its memory and drop entries that no longer apply, and schedule that review as a routine. Weekly works well.